`autoUpdaterIdleRestartHours` ("Auto-update hold while Claude is in front") is an integer key from 1 to 72 for Claude Desktop on 3P (third-party deployments), available since version 18.57950.0. It sets how many hours after download a Claude window in front can hold back an update on an idle device. Unset, the hold lasts until the update force-installs. A value of 1 means once idle, and 8 means after about 7 hours. A number above `autoUpdaterEnforcementHours`, the force-install window, has no effect.